**`continue_` in Python Agent SDK hook output**

`continue_` is the Python spelling of the control field in `SyncHookJSONOutput` that says whether to proceed after a hook callback runs. Write it with the trailing underscore in code that uses the `claude-agent-sdk` package. The SDK converts the key to `continue` automatically when it sends the hook's output to the CLI, so no manual renaming is needed.

```python
async def my_hook(input_data, tool_use_id, context):
    return {"continue_": True}
```